Pydantic AI is the name of a plugin listed in the Claude marketplace on claude.com, at claude.com/marketplace/plugins/pydantic-ai. Its listing opens with the line "Write accurate Pydantic AI code from the start," which states the plugin's intended job: helping produce correct code for Pydantic AI on the first pass. That description is the listing's own claim about the plugin. The listing page also has a link for viewing the plugin's source.